An agent loop on the Claude API can write its full conversation to the prompt cache on each request even though its prefix has not changed by a byte. Look at the turn shape: count the positions one turn adds, treating parallel tool-call runs as a single position. Above 20, the earlier cache entry is out of reach, and diffing payloads will find no fault. The limit being exceeded is the 20-block lookback window.